# Troubleshooting the Claude Science desktop app on a managed Mac

These entries cover the standalone Claude Science desktop app, which has closed (access ended December 16, 2026, or January 8, 2027 for Enterprise). Claude Science is now in Claude. On a Mac, the app opens either in a browser tab or in its own window, so find out which form the member has.

**Earlier work disappeared after a configuration push.** See whether config.toml now sets `data_dir = "<path>"`. That key keeps conversations, artifacts, and workspaces in a managed location, such as a new folder covered by backup tooling. Existing work stays in the old folder, where Claude Science no longer shows it. Confirm also that the new data folder is inside the member's home folder, as it should be on macOS.

**A PPPC profile doesn't cover the app in its own window.** In that form the app has the bundle identifier `com.anthropic.claudescience`, and macOS regards it as a different app from Claude Science in a browser tab. Add an entry for that identifier to any Privacy Preferences Policy Control (PPPC) profile that grants Claude Science access.

**Updates can't connect through the proxy.** A browser-tab copy uses the app's proxy settings, checks in the background, and shows **Update available**. An own-window copy uses the proxy in macOS network settings and the certificates that macOS trusts, downloads updates by itself, and installs them when the app quits. Check the settings that match the member's form.

**The app in its own window doesn't look for updates.** It skips the background check when the member's account can't write to the app or its folder. The member can choose **Claude Science > Check for App Updates…**, and macOS asks for an administrator's password to install the update.